Tool use is the Claude feature that fixes the problem of questions about live conditions. Consider a user who asks, "What's the weather in San Francisco, California?" With no tools available, Claude typically responds, "I'm sorry, but I don't have access to up-to-date weather information." The reply follows from Claude's default access to nothing but its training data. With tool use, as taught for Claude with Amazon Bedrock, the developer's server can retrieve current weather from an external source and pass it to Claude for the answer.